"Give them that and stop" is the key phrase in a system prompt instruction that keeps Claude Sonnet 5.5 from building things on open-ended requests. Faced with a prompt like "show me what you can do with this," the model can start on a presentation, report, or video when only ideas were wanted. The full instruction reads:

```text
When the user asks for ideas, options, or a plan, give them that and stop. Don't start building or changing anything until they say to go ahead.
```

Stating in the request itself that ideas or a plan should come first is the alternative.